**How to build a win-back list with the review-reputation skill**

A quiet customer is one who has stopped ordering, and a win-back message is an attempt to bring that customer back. The review-reputation skill in Anthropic's Small Business plugin gives Claude the following guidance for both.

1. **Measure silence per customer.** Compare each customer's current gap with that customer's own median interval between orders. Sorting everyone by days since last order is the mistake to avoid, because such a list fills up with annual customers who are perfectly happy and one-time buyers who were never going to return. The owner works the top of it, finds it worthless, and stops using it.
2. **Rank by past value.** The skill's position is that fifteen names the owner will actually call beat two hundred they won't.
3. **Move one group to the top.** Anyone who left a bad review and then went quiet goes first, whatever they spent. In the skill's words, "they said what was wrong and left anyway."
4. **Ask before drafting.** Find out from the owner what is on the table: an offer, a plain note, or a call from the owner. Write only within that answer. A message promising 20% off binds the owner once it lands, so an unauthorized discount converts a churn problem into a margin problem, and the owner learns of it when the customer redeems it.
5. **Say when a call is better.** Claude should state plainly when a call beats a coupon. The skill's illustration is that an email to someone who spent USD 9,000 reads as a mailing list.